During a sweep, the policy-monitor skill of the ai-governance-legal plugin (anthropics/claude-for-legal) has Claude read signed or approved vendor AI reviews. It extracts the vendor added, the data use terms agreed to, and any accepted AI-specific provisions that differ from the standard positions in `~/.claude/plugins/config/claude-for-legal/ai-governance-legal/CLAUDE.md`. It flags vendors whose data use terms the AI policy should reference, and approved deviations from standard positions that the policy implies the company holds.